# Worked example: a Claude Max subscriber cancels from Claude Desktop

Priya signed up for Max in Claude Desktop on her Mac. Her next billing date is the 20th of the month, and on the 12th she decides to take a break for a few months. She uses Claude Duet with several scheduled tasks and has part of this cycle's monthly API credits left.

**Timing.** To avoid paying for another period, Priya needs to cancel at least 24 hours before the billing date. The 12th leaves ample margin.

**Steps.** She opens the desktop app, clicks her name in the lower left corner, and selects "Settings." Under Settings > Billing she clicks "Cancel." The same path works in Claude Desktop on Windows or Linux, and after logging in to claude.ai in a web browser.

**The remaining days.** Her cancellation takes effect only at the end of the current billing period, so she goes on using Max until then.

**Monthly API credits.** These are included with Max, Ultra, and Team plans and are not purchased, so Priya can't get a refund for the unused portion. They expire at the end of each billing cycle. She receives no new monthly credits after cancelling, though what she already has stays usable until it expires. Getting a refund for the plan would have had the same effect on these credits.

**Claude Duet.** When Max ends, Priya can no longer open Claude Duet, and her scheduled tasks go on hold. Anthropic keeps her Claude Duet data, which suits her because it will be waiting when she resubscribes. Had she not wanted it kept, she would have needed to delete it before the plan ended.